At the Planned level, which is second in the four-level example maturity model from Anthropic's code modernization playbook, an organization keeps basic inventories of its legacy systems. These record lines of code, age and criticality, but they come without sophisticated analysis of ROI (return on investment). Some automated conversion tools help with the work, although humans still manually verify most of the code translations.